The citation gate is a check in the Detect stage of the fraud-detection skill in Anthropic's Claude for Healthcare plugin. It requires each finding to carry its source-row id, which points to the reference-data row that triggered it. A finding that cannot cite its NCCI, PFS (Physician Fee Schedule), LCD (local coverage determination) or LEIE (exclusion list) row is dropped before it ever reaches the model. The skill's README states that every dollar traces to a deterministic source row and that every adjudication cites the policy text it relied on.